**Did anyone test for remembered answers?**

A maintainer of a point-of-sale plugin wants a Claude coding agent to fix bugs in a repository that has never been public. She suspects that coding scores partly reflect tasks remembered from training and asks where that was examined.

In Anthropic's "Optimizing for cost and intelligence" guide, the recall check is described for SWE-bench Pro, from Scale AI's 2025 paper "SWE-Bench Pro: Can AI Agents Solve Long-Horizon Software Engineering Tasks?" The benchmark is public, and models can reproduce parts of its tasks from training. A model judge found strong signs of recall on some problems, and Anthropic recounted cost and score comparisons on the subset without them.

The details are in reference 3 of the guide. Scores on Anthropic's subset are not comparable to the public leaderboard, and she should still confirm a model choice on her own bug tickets.